Two services at a meal-kit company want strict checking of Claude's replies at different scopes. The menu writer needs it on a single important call, while the support bot's team wants it everywhere without editing each call.

The Anthropic Java SDK has a `responseValidation` setting for both. It checks that a response is completely well-typed upfront, where the default is to throw `AnthropicInvalidDataException` only once a mismatched property is directly accessed.

For one request, pass `RequestOptions` as the second argument:

```java
import com.anthropic.core.RequestOptions;
import com.anthropic.models.messages.Message;

Message message = client
    .messages()
    .create(params, RequestOptions.builder()
        .responseValidation(true)
        .build());
```

For the support bot, set it on the client builder, which makes it the default for all method calls:

```java
import com.anthropic.client.AnthropicClient;
import com.anthropic.client.okhttp.AnthropicOkHttpClient;

AnthropicClient client = AnthropicOkHttpClient.builder()
    .fromEnv()
    .responseValidation(true)
    .build();
```